**Our runbook says "restart the Deployment after any credential change" for our Helm-installed MCP tunnel. Is that true for both the certificate and the token?**

That rule is broader than necessary. The tunnel's proxy hot-reloads its server certificate from the Secret mount, whether the CronJob renewed it automatically (programmatic access) or you signed it by hand. A renewed certificate therefore needs no Deployment restart.

The tunnel token is different when you rotate it manually in the Claude Console, without programmatic access. Update the `mcp-tunnel-token` Secret first, then restart:

```bash
kubectl -n mcp-tunnel rollout restart deploy/mcp-tunnel
```

Move quickly on that one, since **Rotate token** invalidates the old token immediately. MCP tunnels on Claude Platform, including Anthropic's Helm chart, are in research preview.